**Q: Our deployment CLI is in Go. What's the way to emit the tag that makes Claude Code recommend our plugin?**

Test `CLAUDECODE` with `os.Getenv` and write the tag to `os.Stderr` as a raw string:

```go
if os.Getenv("CLAUDECODE") != "" {
    fmt.Fprintln(os.Stderr,
        `<claude-code-hint v="1" type="plugin" value="example-cli@claude-plugins-official" />`)
}
```

Put your plugin's official-marketplace name in place of `example-cli`. The hint works only for plugins in `claude-plugins-official` or another marketplace with one of Anthropic's official names. Gating on `CLAUDECODE` covers every Claude Code version, but it also fires when a person runs your CLI in an IDE extension's integrated terminal. If you can require v2.1.172 or later, gate on `CLAUDE_CODE_CHILD_SESSION`.